**I assumed I could rotate the MCP tunnel's CA the week it expires, like our other certs. Does that work?**

That's too late. On a Claude Enterprise MCP tunnel using the "Your own CA" option, where you generate the certificate authority (CA) with OpenSSL and give it to the stack's setup component, the CA is valid for 5 years. The creation command sets this with `-days 1825`. You replace it more than 90 days before its expiry date, so the last week is well past the point where the replacement should have happened. Note the expiry date when you create the CA and schedule the replacement for earlier than 90 days ahead of it.